Years of habit led Chen, a data engineer at a city budget office, to write his nightly usage script around batches of 20 rows. One night the first response held several hundred rows, and his progress counter reported nonsense.

His script calls the Analytics API of Claude for Government without a `limit` parameter, and the default for that case changed. Release 2026.12.02.1 raised the default page size, so a request that sends no `limit` gets up to 1,000 rows a page instead of 20. Chen has two ways forward. He can send a `limit` on each request so that the script no longer depends on the default, or he can leave `limit` out and update the code to accept up to 1,000 rows per page. He chooses the second, since larger pages mean fewer requests for the same data.